**Q: What kinds of everyday tasks is the Parallel plugin for Claude meant for? Concrete examples would help.**

The Claude marketplace listing for Parallel names three. The first is finding sources, either for a fact check or for a competitor analysis. The second is using Parallel as a web scraper for data extraction from pricing pages. The third is aimed at developers: fact-checking code examples against API docs, so a snippet can be compared with what the documentation says.

These suggested uses build on what the plugin offers in general, which is web search, web research and web scraping for public pages. According to the listing, searching the web and reading pages both work without an account.